Before approving a pull request, reviewer Samuel wants to compare a teammate's Model Context Protocol (MCP) sign-in code with the written rules. The change covers both unattended service access and employee access through the company's identity provider. The teammate worked from notes copied out of a chat thread, and Samuel wants the actual specification text.

Both behaviors are defined by MCP authorization extensions: OAuth Client Credentials for machine-to-machine authentication, and Enterprise-Managed Authorization for access through an enterprise identity provider. The two are specified in the `specification/stable` directory of the modelcontextprotocol/ext-auth repository on GitHub, at https://github.com/modelcontextprotocol/ext-auth/tree/main/specification/stable. Samuel can open that directory, read the specification for each extension, and review the pull request against it. The same repository also contains source code and reference implementations for the extensions.